**Questions and Answers: Does Jotform App Builder Cover a Given Project?**

*Which kinds of app does the Jotform App Builder listing mention?*

Jotform App Builder is a no-code app connector for Claude, and its marketplace listing names these use cases: CRM apps, event apps, school apps, internal tools, team workspaces, customer portals, employee onboarding, event registration, booking systems, product catalogs, service directories, membership communities and business dashboards. The listing presents them as examples of "a wide range of use cases."

*What does a request for a brand-new app look like?*

One sample prompt in the listing comes from a restaurant. It asks the connector to create a menu app that has food categories, prices and online ordering.

*What if the app has already been built?*

Another sample prompt handles that case by naming the app. It asks to open an app called 'Employee Onboarding' and to add three things for new hires: a welcome page, an onboarding form and a resource section. Further samples update a 'Customer Portal' app and an 'Event App' in the same way, by name.

*Which tools does the connector include?*

There are nine. Four have "app" in their names: `create_app`, `edit_app`, `download_app_mobile_export` and `mcp_app_request`. The remaining five are `search`, `fetch`, `list_submissions`, `get_teams` and `send_feedback`.